Maybe the first brief Claude sent was hard to scan, or it should put certain people's messages first, or you want a running measure such as "each week, count how many questions in #sales-requests went unanswered for a day." Write that feedback as a reply in the brief's thread, and follow it by asking Claude to update the routine. This is how you tailor a morning brief, a scheduled routine set up in a Claude Tag direct message (DM), so the next one fits how you work.